A logistics developer named Tomasz switched his shipment-totals agent so that Claude writes a script to page through records. His dashboard now shows the data-gathering stage running slower than before, and he is tempted to roll back.

He should compare total time first. With programmatic tool calling on the Claude API, where a model-written script makes the tool calls from a code execution container, the fetching requests include writing that script. The Claude Cookbook on latency optimization (November 2, 2026) recorded this pattern with Opus 5.5 at medium effort on an insurance payout sum. Fetching pages took 26.8 seconds from the script against 17.3 with direct calls, 9.5 seconds slower. Answering took 9.2 seconds against 29.6, or 20.4 seconds faster, because the script added the payouts in code and the model only reported the printed total. The whole job finished about 11 seconds sooner.